A data analyst at a game studio wants to query the company's AI usage and spending from a script, but she has no credentials and does not know whom to ask.

The person to ask is the Primary Owner of the studio's Claude Enterprise organization. For the usage and cost endpoints of the Claude Enterprise Analytics API, announced in public beta on May 7, 2026, the Primary Owner takes two steps to get started:

1. Turn on access at `claude.ai/admin-settings/api-access`.
2. Create a key with the `read:analytics` scope.

A scope is the permission attached to a key. The analyst's request to the Primary Owner should name both the page and the scope exactly. The endpoints, which include `usage_report` and `cost_report`, are in beta for organizations on consumption plans; for seat-based plans, cost data only covers extra usage.